When an accounting firm wants to follow up on money owed to a client that bills through Square, it can ask Claude to show the Square invoices by how many days each is past due. The firm can also request the client's customers, invoices and subscriptions. This collection support comes from NumbersGame MCP Square, the plugin in the Claude marketplace that is also called Numbers Game – Square.